The Zoom plugin's Meeting SDK Linux preflight runbook, in Anthropic's knowledge-work-plugins repository, carries a warning about naming: "SDK/API names can drift by version; validate current names against docs/raw-docs before release." In practice, a name used in one version of the Zoom SDK or API may differ in another, so the runbook asks developers to check the current names against the docs or the raw docs before they release.